**Same envelope, different input**

Whether Claude wants to roll the mouse wheel or tap a key, the request reaches your application in one common format: a `tool_use` block with an `id`, the action's `name`, `"toolset_name": "computer"` and an `input`. Three wheel clicks down in the `computer_toolset_20260801` toolset look like this:

```json
{
  "type": "tool_use",
  "id": "toolu_01Yc5h8UmZ2xNv4qA7bP9fRd",
  "name": "scroll",
  "toolset_name": "computer",
  "input": {
    "coordinate": [500, 400],
    "scroll_direction": "down",
    "scroll_amount": 3
  }
}
```

Four presses of Tab use the input `{"text": "Tab", "repeat": 4}` under the member name `key`.